**Short system prompt line to get Claude to batch tool calls?**

Claude API, custom tools. I want one sentence to paste in.

**Answer:** For Claude 4 and later models, put this in your system prompt:

```text
For maximum efficiency, whenever you need to perform multiple independent operations, invoke all relevant tools simultaneously rather than sequentially.
```

It encourages parallel tool use, where Claude returns several `tool_use` blocks in a single response instead of spreading the calls across turns. These models already call tools in parallel by default when a request benefits from multiple tools, so the line makes existing behavior more likely. Note that the wording targets independent operations.